**The verdict round trip**

The verdict round trip is the mechanism behind Inference hooks, which only Claude Enterprise organizations can use. On the outbound leg, whatever the organization chose to check (prompts and tool calls by default) goes to its AI security server, an HTTPS endpoint the organization selects. On the return leg, that server answers allow or deny. What the answer does depends on the settings: with **Enforce verdicts** on and **Mode** set to **Allow the request** or **Block the request**, a deny blocks the request, while in **Shadow mode** a deny blocks nothing. With **Enforce verdicts** off, the server is never contacted.